After a successful call to `POST /v1/organizations/service_accounts` (Create Service Account in the Claude API), the response reports the new workload identity's `id`, `name`, `description` and `organization_role`. It also says when the account was created, last updated or archived (`created_at`, `updated_at`, `archived_at`) and by whom (`created_by_actor_id`, `updated_by_actor_id`, `archived_by_actor_id`). A `type` field set to `"service_account"` completes the payload, which is called a `ServiceAccount` object.